**Making an issue report traceable**

An error handler that keeps only the nested `error` object from a failed call throws away the one value that lets Anthropic follow that call from start to finish. In Claude Managed Agents (beta), the value is stored outside that object, at the top level of the JSON error body, and looks like `req_011CRv1W3XQ8XpFikNYG7RnE`. Its field name is `request_id`, and it belongs in any issue report sent to Anthropic about the failure.